**We're a Claude Enterprise org. Would the older `usage_report` and `user_cost_report` endpoints get us 2025 data or fresher numbers than the new analytics API?**

They give you neither. The four Claude Enterprise reports under `/v1/organizations/analytics/`, namely `usage_report`, `cost_report`, `user_usage_report` and `user_cost_report`, are legacy, but their limits match those of the beta `/v1/organizations/analytics/usage` and `/v1/organizations/analytics/cost` endpoints. The earliest date is 2026-01-01, the lookback is 456 days, and data is delayed by 4 to 24 hours. Switching to them won't help a same-day read or one that reaches before 2026.

Don't confuse them with the similarly named Admin API reports, `/v1/organizations/usage_report/messages` and `/v1/organizations/cost_report`. Those are separate endpoints with no date floor.